Recreating someone's voice and recognizing a person by the sound of it are two things Anthropic doesn't do with audio from Claude users. The purpose is evaluation and improvement of voice mode and dictation, such as testing how accurately Claude understands speech. That work draws on audio from people on Free, Pro, Max, or Ultra plans who opt in, on Claude for iOS or Android, to voice recording sharing.